A `[DEFAULT]` marker in a `legal-builder-hub` configuration shows a field the user was not asked about, since only role and practice area(s) were collected. Running `/legal-builder-hub:cold-start-interview --full` at any time goes through the entire interview, while `/legal-builder-hub:cold-start-interview --redo <section>` revisits a single part. Configs like this come from the quick start path that the plugin's cold-start-interview skill, in the anthropics/claude-for-legal repository, instructs Claude to follow.